**Upgrade memo: a newer Claude model can have preserved thinking on fewer platforms**

To: services that call the Messages API through more than one cloud

We plan three model upgrades. Preserved thinking, which governs whether Claude can use thinking blocks that we return from earlier turns, is always on in the Messages API and in Managed Agents for models that support it. Support is limited to select models, though, and each platform has its own set, so every upgrade needs a platform check. "Amazon Bedrock" below means the offering that is separate from Amazon Bedrock (bedrock-runtime).

**Claude Sonnet 5.5 to Claude Sonnet 5.6.** The current model is covered on every listed platform. Claude Sonnet 5.6 has a single gap, which is Amazon Bedrock.

**Claude Opus 5.5 to Claude Opus 5.6.** Here we also start from full coverage. Claude Opus 5.6 is missing from two lists: Amazon Bedrock and Microsoft Foundry (hosted on Azure).

**Claude Fable 5.1 to Claude Fable 5.2.** Claude Fable 5.1 is absent only from Microsoft Foundry (hosted on Azure). Claude Fable 5.2 shares that absence and adds Amazon Bedrock.

**Unchanged: Claude Haiku 5.5.** Like Claude Opus 5.5 and Claude Sonnet 5.5, it has preserved thinking in the Messages API on the Claude API, both Bedrock offerings, Claude Platform on AWS, both Claude Models on Google Cloud offerings, and both Microsoft Foundry hostings.

**Action.** All three upgrades lose their listing on Amazon Bedrock, so services there keep their current models. Services on Microsoft Foundry (hosted on Azure) can take the Claude Sonnet 5.6 upgrade but stay on Claude Opus 5.5.